# How to keep prompts for Microsoft 365 tools before updating Claude Desktop on 3P

These steps are for administrators of Claude Desktop on third-party (3P) deployments who use the built-in Microsoft 365 connector (`microsoft365`), an MCP server bundled in the app.

1. **Find the tools with no policy.** The entry accepts `toolPolicy`, the per-tool approval setting that every managed server supports. Without a policy, the default is a prompt before each call to a write tool, except in a task in Auto mode and, from Claude Desktop 20.12914.0, for most Microsoft 365 write tools in a Code session in Auto mode or bypass permissions mode.

2. **Review reads.** From Claude Desktop 20.3155.0, the connector's read-only tools are used in the Claude tab without asking the user when no policy is set.

3. **Review Code sessions.** Before 20.12914.0, Microsoft 365 write tools prompt in a Code session. In 20.12914.0 or later, the safety classifier decides on most of them in a Code session in Auto mode, and the user sees no prompt. New Code sessions begin in Auto mode by default, so users meet this behavior without choosing a mode.

4. **Review approval length.** Also from 20.12914.0, an approval for most Microsoft 365 write tools can last longer when no policy is set.

5. **Set `"ask"` on the tools that must always prompt.** In `toolPolicy`, give each such tool the value `"ask"`. The user is then asked before every call to it, including in Auto mode.

6. **Deploy the policy first.** Put the `"ask"` values in place before devices update to the newer Claude Desktop version.